**Tool arguments that Claude Code can't serialize for a channel**

An extremely large array or a circular structure in a tool's arguments may be impossible to serialize safely when Claude Code relays an approval prompt to a channel's MCP server. Starting with v2.1.234, only the affected value in `input_preview` is replaced. Its key still comes through, and the remaining fields look as they otherwise would. The placeholder that stands in for the value is `(value unserializable)`. Permission relay is part of channels, a research preview feature.